**My understanding is that JPMorganChase only points Claude at code, and knowledge work is still a future plan. Correct?**

That is mistaken. Anthropic's November 9, 2026 article on JPMorganChase stated that knowledge work with Claude was already underway at the firm. It noted that much of the product development lifecycle takes place outside the code, and listed four such areas: research, requirements, design and planning. One case it described was product teams turning requirements directly into engineering backlogs.